Prompt cache keep-alives on the Claude API are requests that set `max_tokens: 0` and resend a prefix with no changes. One goes out every 4 minutes, and the interval is counted from the moment the previous request started. Their job is to keep the 5-minute prompt cache warm while a session is idle. Anthropic measured the technique on Claude Fable 5.1 on August 26, 2026: each keep-alive that got an answer refreshed the cache, and the response to it reported no output tokens.